Triage rights, a place in the GitHub organization and eligibility to lead a Working Group or Interest Group come together at one step of the Model Context Protocol (MCP) project's ladder. Reaching that step takes at least 2-3 months of meaningful contributions, and completing those months does not make promotion automatic. SEP-2148, "MCP Contributor Ladder", created on 2026-01-15, describes the holder as an established, active contributor and names the role Member.